**Letting Claude into a supplier portal without pasting a password**

Rosa buys produce for a restaurant and wants Claude to check delivery slots on a wholesaler's portal. The portal asks for a login, and she is reluctant to put her password in a chat message.

The built-in browser in Claude Desktop, which opens beside her conversation, may show a secure sign-in form at this point (macOS or Windows only, and not on every site or in every organization). Rosa confirms the site address displayed on the form, then either enters her details or declines. The browser types them into the site, and the form is designed so that the password stays out of her conversation with Claude.

Some risk remains. Claude may be able to read anything she entered that the portal displays on a page, and after sign-in Claude can act as Rosa on that site.